So that a sendable quote and an internal cost basis cannot be mistaken for each other, each sits inside its own pair of markers:

```
=== CUSTOMER QUOTE — SENDABLE ===
=== END ===

=== INTERNAL COST SHEET — NOT FOR CUSTOMER ===
=== END ===
```

The first block holds only the quote, laid out in the plant's template. The second holds the cost basis, and a prose account of costs lacking these markers is not accepted in its place. Any other remarks for the estimator are written outside the two blocks. This format is used by quote-build, a skill in Anthropic's Claude for Manufacturing plugin.